While wiring Claude Opus 5.6 into a meeting-summary tool, a developer finds a setting that will make the 403 errors stop. A teammate asks what exactly it changes before anyone flips it. The tool runs on Claude Models on Google Cloud (Google managed), which Google operates as part of Agent Platform.

The setting is data sharing. Turning it on gives Anthropic access to the prompts sent to Claude Opus 5.6 and to the model's responses. It is how a project meets the 30-day data retention requirement for this model, and requests return 403 until it is on.

There is one other route. Customers who need zero data retention should leave data sharing off and contact their Google Cloud or Anthropic account team. Projects approved to use Claude Opus 5.6 with zero data retention are exempt from the 403 error.